**Q: We'll have a whole room on one Anthropic API key for "Ship Your First Managed Agent". What stops everyone's agents from getting mixed up?**

The workshop app expects a shared key and keeps resources apart by name. On first run, each user gets a handle such as `ada-4f2c`, saved in `.sre-state.json`. A user who wants a particular handle sets `SRE_HANDLE` in `.env`:

```
SRE_HANDLE=ada-4f2c
```

Every agent, environment, skill and memory store that the app creates on Claude Managed Agents has the handle in its name. Where the API accepts metadata, the resource is tagged with the handle too. The handles separate names only: the workshop's README warns that anyone holding the shared key can still read or delete anything it can reach.